A 403 response from Claude Platform on AWS shows that the request reached the server. Two causes are worth checking: a wrong `workspace_id`, and a missing IAM action on the principal, the AWS identity making the call. An absent workspace ID is not the explanation with an SDK client, since that case throws when the client is constructed and nothing is sent.